`client.beta.deployments.pause()` in the Claude API's Python SDK pauses a scheduled deployment, the Claude Managed Agents (beta) resource that starts agent sessions on a cron schedule. From the moment of the call, scheduled triggers are suppressed, and the deployment's `paused_reason` becomes `{"type": "manual"}`. Sessions that earlier runs started keep going. The deployment's `run` endpoint also stays usable, so manual runs are allowed during the pause.

```python
client.beta.deployments.pause(deployment.id)
```